Memory systems for Claude Fable 5 can be as simple as a Markdown file where the model writes notes. The model performs particularly well when it can record lessons from previous runs and reference them later. The suggested prompt sets both the layout and the scope, so that successes are kept alongside fixes and each comes with its reason:

```text
Store one lesson per file with a one-line summary at the top. Record corrections and confirmed approaches alike, including why they mattered.
```